**`multiagent_20261001` with workflows enabled**

`multiagent_20261001` is the `type` used in a Claude Managed Agents agent's `multiagent` field to turn on dynamic workflows. Set the field to this value:

```json
{"type": "multiagent_20261001", "workflows": {"type": "enabled"}}
```

Dynamic workflows, released in beta on October 9, 2026 with the `managed-agents-2026-04-01` beta header, let the agent write a program that runs many agents in phases. The agent's system prompt is where you tell it when to start a run. Each run reports through `workflow_run.*` events on the session's event stream.